**Q: Did a sampling default in the Claude Messages API ever change underneath existing code? If so, was it one model or everything?**

One did, and it applied to all models. On May 22, 2025, the default for `top_p`, the nucleus sampling parameter in the Messages API, went from 0.999 to 0.99. Anthropic's stated aim was to increase answer quality and decrease tool errors.

Because it was a default, the change reached requests that left `top_p` unset, with no code edit on your side. Reverting it took one explicit setting: passing `top_p` as 0.999 restored the earlier value.